In a self-paced `/loop` in Claude Code, Claude decides after each iteration when the following one should start, within a range of one minute to one hour. If the loop should end instead, Claude passes `stop: true`, and the scheduled wakeup is canceled. A Stop hook can see a pending wakeup through the `session_crons` field of its input. Both the rescheduling and the stop go through the built-in `ScheduleWakeup` tool.